A podcast host's Ruby assistant keeps going long past its turn limit. Claude asks to unpublish an episode, the app refuses, Claude asks again, and the configured cap never triggers.

The refusal is a take-over in the tool runner (beta) of the Claude API Ruby SDK: the app sends the assistant message and a `tool_result` for every call itself. The call belongs inside `each_message`:

```ruby
runner.feed_messages(
  { role: "assistant", content: message.content },
  { role: "user", content: tool_results }
)
```

That part is working, since in Ruby a take-over stops the tool function and the episode stays published. The gap is in the accounting. `max_iterations`, which bounds the runner's loop, doesn't count turns that were taken over. The developer has to keep a separate counter, raise it on each `feed_messages` call, and end the run when it reaches the app's own limit.